**Handover note: you have inherited a slow Claude API application**

Welcome to the meeting-notes assistant. People say it feels sluggish, and this is the order in which I would look. None of it costs anything in API charges.

Open the logs first, since they are the cheapest evidence. Each Claude API call has a timestamp and a `usage` object. Roll those up per task, where a task here is one finished set of notes.

The logs will not give you the whole profile. Structural facts exist only in the code, in two places: the part that builds requests, and the agent loop that makes calls and runs tools until the task ends. Read both with four questions written down:

1. What does each call send, and is it cached? Look at whether the long instructions are read again on every call.
2. How many calls does one task make, and what happens between them? Our calendar and directory lookups run in those gaps.
3. What does the model write? Count thinking as well as the visible text.
4. What does the user see while waiting?

The fourth answer decides whether streaming is worth proposing. In the desktop panel a person sits and watches for the notes, and the code does not stream, so streaming belongs among your proposals. Describe it accurately: it shortens the felt wait more than the total time. The archive worker calls the same function with nobody looking at the response, and streaming is not a lever to raise for that caller.